**With the block on other accounts turned on, exactly who can still sign in to Claude Desktop? I assumed only our own members.**

More accounts than that stay allowed. With **Block other accounts after a member signs in** enabled in your Enterprise Admin Console, Claude Desktop accepts accounts in your organization and accounts in any organization on your **Allowed organizations** list.

Shared membership widens the set further. Suppose one of your members also belongs to a second organization that has the same switch on. Where that account uses Claude Desktop, the second organization remains allowed, and so do the organizations on the second organization's own list.